The maintainer of a note-taking app already has an MCP server that exposes tools for searching and tagging notes. To let Claude use them from Go, she has started an adapter that copies each tool's schema into the SDK's types and translates every result back.

That adapter duplicates something the Claude API's Go SDK provides. The SDK turns an MCP server's tools into tools for its beta tool runner, the helper that runs the tool use loop automatically, so schemas and results should not be converted by hand. The helper package has to be installed first:

```
go get github.com/anthropics/anthropic-sdk-go/v2/mcp
```

After that, `mcp.NewBetaTool(mcpTool, session)` takes one tool from the server plus the open MCP session and returns a tool that can go in the `[]anthropic.BetaTool` slice passed to the runner.